**I'm a product manager and have never built an agent. Honestly, I'm not sure where it belongs on my list. What does the Claude Managed Agents PM recommend?**

Jess Yan recommends starting right away. In "Product development in the agentic era," the Claude Managed Agents product manager writes: "If you're a product manager and you haven't built an agent yet, that's where I'd start this week." She adds that the experiments and tools you have always wished existed are "a single prompt and a few API calls away." Her advice comes from her own experience. A year before she wrote, she says, this kind of work would have crawled along in cross-functional staffing requests, chaotic spreadsheets or half-baked concepts she never got to try.